Priya manages IT for a chemistry department with a mixed fleet: older Intel Macs, newer Macs, Linux workstations, and some Windows laptops with Arm chips. Researchers keep asking which machines Claude can execute analysis code on.

For Claude Science, the answer depends on the machine's role. As a researcher's own computer, a Mac, a Linux computer, or a Windows PC all qualify. Two types have version minimums for the Claude desktop app: Intel Macs need 19.9903 or later, and Windows on Arm PCs need 19.17116 or later.

The list differs for a machine connected as a server, lab machine, or cluster. That role takes a Linux machine, an Apple silicon Mac, or a Windows PC with WSL (Windows Subsystem for Linux). Priya's Intel Macs can serve as personal computers once the app is current, but they aren't among the listed server options.